Amara is building an internal status page that shows one card for each place her organization exports Claude traces to. Before laying out the card she needs to know what a lookup gives back.

The data comes from the Claude API's Retrieve a Telemetry Destination endpoint, `GET /v1/organizations/telemetry_destinations/{destination_id}`, which returns a `TelemetryDestination` object describing an OpenTelemetry destination. Its example 200 response has eleven top-level fields:

- `id`
- `created_at`
- `delivery_health`
- `display_name`
- `endpoint_url`
- `header_names`
- `state`
- `traces`
- `type`
- `updated_at`
- `workspaces`

The value of `type` is `"telemetry_destination"`. In the example, `created_at` and `updated_at` are timestamps such as `"2019-12-27T18:11:19.117Z"`, and `delivery_health`, `state`, `traces` and `workspaces` are nested objects, so her parser has to go one level deeper for those four.